**Preserving tunnel logs without slowing the shutdown**

Stopping a compromised tunnel stack must not wait on file copies, so log collection in a Claude Enterprise MCP tunnel incident is kept short: 1 minute at most. An engineer with two installs writes two separately named files, and the same goes for additional projects. Each file may contain sensitive data and belongs on a safe system, provided that moving it causes no delay. The first install's logs are written to `~/tunnel-logs.txt`.